**A teammate insists Claude's Files API is still a beta feature and that I have to opt in before listing or deleting files from TypeScript. Is she right?**

That information is out of date. The Files API is out of beta, so in the TypeScript SDK you call `list()`, `retrieveMetadata()`, `delete()` and `download()` directly on `client.files`, with no beta header. The older opt-in was the `files-api-2025-04-14` header, and these calls don't need it.

Check your version, though: this usage needs `@anthropic-ai/sdk` 0.119.0 or later.

```typescript
import Anthropic from "@anthropic-ai/sdk";

const client = new Anthropic();

for await (const f of client.files.list()) {
  console.log(f.filename);
}
```

The Files API isn't offered on Amazon Bedrock or Google Vertex AI.